Finding a thinking block at the start of a Claude Haiku 5.5 response is normal, even if the request never asked for thinking. Position is therefore an unreliable way to locate the answer, and the `type` field of each content block is the thing to check. Any `thinking` blocks should also be passed back unmodified alongside tool results. This behavior comes from adaptive thinking, which Claude Haiku 5.5 runs unless the request includes `thinking: {"type": "disabled"}`.